Explicit human sign-off on anything bound for leadership, a provenance footer stating each answer's tier, freshness and owner, and a standing eval that sanity-checks each domain's top KPIs against the blessed dashboard daily: Anthropic's data team uses all three against one problem in its Claude analytics agent. That problem is a wrong answer plausible enough to be used with no objection. The team wrote in June 2026 that its online validation does not fully catch this and that it lacked a robust solution so far. It calls this the silent failure mode.